A thread in the message threads beta, where the Claude API keeps a conversation for later requests, has two time limits. Plan for it to expire 5 minutes after the last response that the API stored. The API also deletes every thread no more than 1 hour after its last use. When a later request gets a 404 error and `error.details.error_code` is `thread_not_found`, the client sends the full conversation again and starts a new thread.